SDK compatibility between hosted and self-hosted Claude Managed Agents comes from three shared elements: the routes, the event stream, and the error format. A self-hosted server uses the same ones as the hosted service, so the SDK works with either. Compatibility at that level doesn't make the two identical. An application should be reviewed before the move for hosted features that the server lacks, such as cloud environments; features that stay off until a server setting enables them, such as MCP servers; and features that behave differently, such as tool confirmations.